An Agent Skill's instructions stay on the filesystem, outside Claude's context window, until a request calls for them. Suppose a user writes "Extract the text from this PDF and summarize it" and a custom `pdf-processing` Skill is equipped. Claude runs `cat pdf-processing/SKILL.md` through bash, receives the file's contents, and works through the task using what it read. That bash read of `SKILL.md`, the file holding a Skill's main instructions, is what triggering a Skill means.